# Questions and answers: Personal Finance when your plan, account, or device changes

Personal Finance is Claude's beta for viewing and asking about bank accounts linked through Plaid. It is offered on Pro, Max, and Ultra plans in the US, links US banks only, and isn't available in Claude Duet.

**Does ending my paid plan disconnect my banks?**
No. You lose access to Personal Finance and Claude can't read your accounts in chats, yet the links remain until you unlink them. Do that before the plan ends if you aren't coming back.

**What if I resubscribe?**
You find your banks and dashboard as you left them, although a bank may ask for another sign-in.

**I forgot to unlink before my plan ended. Can I still do it?**
Yes, on the web. Click "Customize" in the sidebar ("Plugins" on some accounts), then "Connectors." If "Plaid" is listed, open it, click the button beginning with "Unlink," and confirm. Otherwise, disconnect Claude at my.plaid.com or contact Support.

**Does Claude ever unlink banks for me?**
It does so when you start a move to a Team or Enterprise organization, and when you delete your Claude account. For a deleted account, the unlinking follows once the deletion is processed.

**Will a data export preserve my dashboard?**
Not yet. Exports leave out the saved Personal Finance dashboard.

**What should I do about a lost phone or laptop?**
Log that device out by managing your active Claude sessions.